**Reading the message after a drag into a Cowork project**

A message that lists at most three names and then a number tells you that some of the files or folders you dragged into a Cowork project couldn't be added; the number covers those not named. When nothing from the batch was added, look at the paths in the selection. The app adds none of the items if one of them is a `\\server\share` path.